Short-lived tokens already work for a drone-survey company: its deployment uses them to set up the private link to a flight-log server. A developer now plans to reuse the same token in the reporting service that asks Claude to summarize flights.

That token has the wrong scope. For MCP tunnels on Claude Platform (research preview), programmatic setup uses Workload Identity Federation, in which your stack mints short-lived API tokens from your identity provider, with the `workspace:manage_tunnels` scope. This scope grants no access to the Messages API.

The reporting service calls the tunneled Model Context Protocol (MCP) server through the Messages API, so a federation token for it must meet two conditions. It has to carry the `workspace:inference` or `workspace:developer` scope, and it has to be for the workspace where the tunnel was created.